The `session.status_run_started` event in Claude Managed Agents is the webhook to register when a self-hosted sandbox worker should start on demand. A self-hosted sandbox is an environment created with `config.type: "self_hosted"`, where tool execution happens on your infrastructure and a worker claims work from Anthropic's queue. With this webhook in place, the worker does not have to run as an always-on poller. Each verified delivery becomes the trigger to drain the work queue in the background and hand every claimed item to `handle_item()`.